**Mapping Claude Managed Agents sessions onto a traffic-light widget. Which webhooks count as status changes, and what does each one mean?**

Four types start with `session.status_`:

- `session.status_run_started` fires on every transition to `running`, so one session can produce it repeatedly.
- `session.status_idled` means the agent awaits input (a tool approval, a custom tool result or the next message) or has paused at its session budget. With async tools, it might not fire for a call that waits on you.
- `session.status_rescheduled` means a transient error occurred and the session is retrying automatically.
- `session.status_terminated` means the session ended, on completion or on error, so it shouldn't turn the light red by itself.

Deliveries can arrive out of order, so set the color from the session you fetch.